What a plugin contains and how its content scan turned out can both be read from a listing in the Claude Enterprise Plugins API, as this excerpt of one entry shows:

```json
"content_scan": { "status": "completed", "assessment": "pass", "reason": null },
"components": [
  { "type": "mcp_server", "name": "crm", "description": null }
],
"reach": "remote"
```

The same entry also carries `type` (`"plugin"`), a `plugin_`-prefixed `id`, `name`, `display_name`, `description`, `served_version_id`, `served_version_pinned`, `latest_version_id`, `manifest_version`, `owner`, `marketplace_id`, `created_by`, `organization_installation_preference`, `organization_installation_preference_inherited`, `created_at` and `updated_at`. These plugin objects sit in the response's `data` array, next to a `next_page` token.